The `<hash>` in a `sha256:<hash>:<path>` reference is what confirms text that Claude sent to a connector through a file, in Compliance API remote session transcripts (Claude Enterprise only). The check is needed because a tool can return text resembling a `[Text from file ...]` entry. Take an untruncated entry, compute the SHA-256 hash of the UTF-8 text after its first line, and compare the result with the hash in the `tool_use` block's `input`. Connector results saved to a file come with no hash, so this check isn't possible for them.